An auction house has an agent export each sale's lots to CSV, judged by a checklist whose main line is "The data looks good." One export passes with estimates written as words, and a tidy one gets sent back for revision.

The checklist is the rubric of an outcome in Claude Managed Agents (beta), where a grader evaluates the agent's file and feeds the result back for another iteration. The grader scores each criterion independently, so a vague line produces noisy evaluations. The fix is to make every criterion explicit and gradeable, in the style of "The CSV contains a price column with numeric values."

```markdown
# Lot Export Rubric
- The CSV contains a price column with numeric values
- Every row has a unique lot number
- No row has an empty description
```

Each line now names one checkable property. The rewritten markdown goes in the `rubric` field of `user.define_outcome`.